A change in what tokens cost is not a change in how much room they take. When you work out whether a Claude API request fits in the model's context window, count the tokens in any cached prefix just as you count the rest of the input. The feature behind those prefixes, prompt caching, affects price only in this respect. For conversations that regularly near the limit, the tool to use is server-side compaction, in beta for Claude 4.6 and later models and Claude Mythos Preview.